Losing zero data retention is a possible side effect of choosing the wrong AWS account for reselling Claude on Amazon Bedrock. If the account has zero data retention today, or if the company's own requests in it are already under Enterprise Frontier Safeguards (EFS), pick a different one. The steps disable EFS and Enterprise Data Controls for whichever account they run in, and zero data retention could end with them. This warning applies to the setup for becoming an EFS platform, a company that offers EFS to its end customers.